**Q: My plan's Claude API credits keep running out before the month ends. What can I change to stretch them?**

Two things drive most of your monthly cost: which model you use and how frequently your application runs. With credits from a Claude Max, Ultra, or Team plan, three changes reduce consumption:

* Match the model to each task instead of using one for everything.
* Use prompt caching where the same context is sent repeatedly.
* Send work that can wait for its answer through the Message Batches API, which costs 50 percent less.

A nightly summarization job, for instance, needs no immediate response and suits the Message Batches API.